**`content_sha256` in `anthropic_beta_bedrock_memories`**

`content_sha256` is a read-only field on each item from the Anthropic Terraform provider's `anthropic_beta_bedrock_memories` data source. It holds the lowercase hex SHA-256 digest of the memory's UTF-8 `content` bytes, 64 characters long, and it is always populated regardless of the `view` argument. The server applies no normalization. Clients can therefore compute the same hash locally, both for staleness checks and as the value for a `content_sha256` precondition on update.